Permanently deleting an automation and overwriting a study's settings are two actions that alter existing work, and Claude is able to take both. Claude can also generate participant invite links and deliver results to Slack, HubSpot, Gmail or a webhook, using automations configured by the user. The Claude marketplace listing for Perspective AI gives these under "What Claude can change."